**Three token endpoints, three configurations**

The `oauth_exchange` supplier connects a self-hosted Claude Managed Agents server to a model gateway that takes short-lived tokens. The server asks your HTTP callback (`assertion.url`) for an assertion, a signed statement that's usually a JWT, and swaps it at your OAuth token endpoint (`exchange.token_url`) for the access token that goes to the gateway. How much you configure depends on the endpoint.

**Endpoint A wants only a grant type and an assertion.** Those two items are exactly what the server sends by default, so the basic block is enough:

```yaml
inference:
  credentials:
    supplier: oauth_exchange
    assertion:
      url: "https://app.example.com/assertion"
      auth: { type: mtls, cert_file: /etc/callback/client.pem, key_file: /etc/callback/client.key }
    exchange:
      token_url: "https://login.example.com/oauth2/token"
      grant_type: "urn:ietf:params:oauth:grant-type:jwt-bearer"
```

**Endpoint B demands more in the request.** Extend `exchange` with whichever of `client_id`, `scope`, `params`, or `auth` it requires. The callback keeps returning an assertion.

**Endpoint C needs something that those four fields can't express.** Remove `exchange` from the block. Your callback now obtains the access token on its own and returns it in the `assertion` field, and the server sends that value to the gateway.

For A and B, inspect one real reply from the endpoint. The server stores a token when the reply includes `expires_in` or the token carries an `exp` claim, and either one is sufficient. When both are absent, model calls still carry a token, but the server asks for another one on every model call.